A developer who expects exactly 20 rows from a Claude Enterprise effective spend limit listing may be surprised when a Python `for` loop keeps going past the twentieth member. Nothing is wrong: the Anthropic Python SDK fetches the next page of Spend Limits API results whenever the loop needs it, and the `ant` CLI does likewise. The number passed in the beta call `client.beta.organization.spend_limits.effective.list(limit=20)` only says how many results make up one page, which is the meaning of the `limit` parameter.